**An empty resource list in a Bedrock session listing**

An empty array of resources on a listed Managed Agents session does not prove that the session has none. The beta Amazon Bedrock endpoint `GET /anthropic/v1/sessions` shows only memory stores, reduced to the type tag `memory_store`, the resource's `sesrsc_...` ID in `id`, and the store's `memstore_...` ID in `memory_store_id`. Resources of other kinds, and a memory store resource's other fields, become visible by retrieving the individual session. The trimmed array is the `resources` field.

```json
{ "id": "sesn_011CZkZAtmR3yMPDzynEDxu7", "resources": [] }
```